**I don't want every passing commit of my plugin shipped to Anthropic's directory automatically. How do I stop that?**

Turn auto-publish off. The control has a different name depending on when you use it in the developer portal at claude.ai/directory/manage. While submitting, it's the **Auto-publish passing versions** toggle on the **Review and submit** step. Once the plugin is submitted, use **Publish new versions automatically** on the plugin's **Settings** tab.

Don't rely on the plugin's current publish setting to hold versions back. Anthropic applies that setting and can change it, so switching the toggle off yourself is the way to keep later versions from going live by themselves.